**Switching prompt caching on for a whole request**

A multi-turn agent on the Claude API resends the same tokens each turn, and prompt caching lets it reuse them rather than reprocess them. The Python agent in the August 9, 2026 Claude Cookbook cost optimization guide toggles this with a `cache` flag. When the flag is set, one extra argument goes onto the Messages create call itself rather than inside a content block. That argument is `cache_control`, with the value `{"type": "ephemeral"}`.

```python
extra = {}
if cache:
    extra["cache_control"] = {"type": "ephemeral"}
r = client.messages.create(
    model=model, max_tokens=4096, system=system, messages=messages, **extra
)
```